Business Associate Agreements (BAAs) figure in two separate rules for Enterprise Frontier Safeguards (EFS), which is in beta on Google Cloud's Agent Platform. First, a BAA with the cloud provider grants no permission to use EFS for traffic that includes protected health information (PHI); that traffic stays prohibited. Second, a company that has a BAA with Anthropic cannot currently get EFS for its organization on this platform.